Every night, an online furniture store submits its whole catalog to the Claude API as one bulk job to rewrite product descriptions. The team's telemetry collector fills with trace data during the run, although nobody studies those traces.

The bulk job is a Message Batch, and API tracing covers it. The Claude API emits `anthropic.messages.create` spans (trace records) for the requests in a batch when it processes them, so a large batch can produce many spans. With the destination set to Full content, those spans also carry the requests' prompts and replies.

The switch is per batch. To turn the spans off, the store sends the batch's create request with a `traceparent` header in which the sampled flag is off. The header goes on the request that creates the batch.